**Q: For `organization_id` in Terraform, I typed our company's name as it appears in the Claude Console. Is that right?**

It isn't. The Anthropic Terraform provider (`anthropics/anthropic`, in beta) expects the organization's ID, which is a UUID. You can get it in two places. The Organization settings page of the Claude Console displays it. The Anthropic CLI also shows it once you have logged in:

```bash
ant auth login
ant auth status
```

Copy the UUID from either place. On the Claude API this argument is required and only the provider block sets it, so pass it through a declared variable, with `organization_id = var.organization_id` in the block and the UUID in `TF_VAR_organization_id`.